Repeating the same research background to Claude, keeping up with new papers, and judging whether a newly released model helps with one's work are three problems that a scientist can solve by building something. A workspace holds what Claude knows about the research, an agent delivers a weekly report on new papers in the field, and a benchmark of five tasks tests new models. Learners create all three in AI Fluency for Scientists (beta) on Claude Academy.